**Q: What app type and redirect URIs do I register in our IdP for Claude apps gateway?**

Register a confidential OAuth/OpenID Connect (OIDC) web application in your identity provider. It takes a single redirect URI, with your gateway's address in place of `<gateway>`:

```
https://<gateway>/oauth/callback
```

After creating the application, assign it to the users or groups who should have access to the gateway. The gateway authenticates to the IdP with this registration's client secret, or with a certificate uploaded to the registration if your IdP uses certificate credentials. Any OIDC-compliant provider that meets the gateway's requirements works, including Okta, Microsoft Entra ID and Google Workspace.